In code review for a sewing-pattern app, one function stands out. After shrinking each pattern sheet to the size the model accepts, it adds blank strips so that both sides divide evenly by 28. Its author feared that Claude's own adjustment would move the marked notches.

That function should be removed. When you send a pre-resized image to the Claude API, leave it unpadded, because Claude takes care of padding. Claude extends every image, resized or not, to the next multiple of 28 pixels along the bottom and right edges; a 924×1307 sheet becomes 924×1316. The origin `(0, 0)` is the top-left corner, and padding doesn't shift it, so a notch position applies directly to the sheet you sent. If the app normalizes positions later, it divides by 924×1307, not by the padded size.